**Before rolling updated Probe SDK assets out to production**

Ahead of a production rollout of a Zoom Probe SDK upgrade, confirm how cache invalidation behaves in both the content delivery network (CDN) and the browser. Updates to JavaScript and WebAssembly (JS/WASM) assets also need a cache-busting strategy, with asset fingerprinting and versioned URLs as the two options named. These are the final two items of the Safe Upgrade Checklist in the Probe SDK reference of the partner-built Zoom plugin for Claude, in anthropics/knowledge-work-plugins.